A paralegal has asked Claude for research on the elements of a claim under New York law. Before she relies on it, she wonders what happens at the end of a run, and whether she will be told anything useful if it breaks.

The `cocounsel-legal:deep-research` skill, which runs Westlaw Deep Research in the CoCounsel Legal plugin, gives Claude instructions for both endings. If a status check returns `is_terminal` as true and the status is 'complete', Claude fetches the report using the `conversation_id`, the identifier returned when the research started. If the status is 'failed', Claude stops and reports the `error_type` and `failure_reason` to the user. It is told to do so in plain language without exposing the field names, so the paralegal should learn what kind of error occurred and why, in ordinary words.